# Troubleshooting: Claude Code in the terminal ignores a console helper script

**Applies to:** Claude Code in the terminal when it is managed from the Enterprise Admin Console. The console can supply a **Helper script** (on the **Connection** page) and an **OTLP headers helper script** (on the **Telemetry & updates** page). Claude Code checks both before execution, for file permissions on macOS and Linux and for file location on Windows.

**First step for any symptom:** ask the developer to run `/status` in Claude Code. It shows why either script didn't run.

**Symptom: requests bypass the organization's gateway or base URL.**
The **Helper script** may have failed its checks. Claude Code then does not use your gateway or base URL, and relies on the provider and credentials set on that computer.

**Symptom: Claude Code doesn't start.**
A failed **Helper script** check has this result when the computer has no provider set, since there is nothing to fall back to.

**Symptom: a developer on a cloud provider has no working credentials.**
After a failed check, a setup that uses a cloud provider without a base URL requires the developer's own credentials.

**Symptom: the installation is correct, yet the Helper script never runs.**
Look at the Claude Code managed settings on that machine. If they set a credential for your cloud provider, such as `AWS_PROFILE`, the **Helper script** doesn't run there.

**Symptom: telemetry lacks the expected headers.**
The **OTLP headers helper script** did not run. Claude Code keeps sending telemetry in that case and leaves out the headers that the script would have supplied.